**Do I need a phone number to make a Claude account, or is email enough?**

You need a phone number, and it has to be from a supported location, meaning one of the places where Anthropic makes Claude available. At claude.ai you begin with "Continue with email" or "Continue with Google", but a phone number from a supported location is required to create the account.

This matters for anyone planning to buy the Pro plan, because new users create an account first and upgrade afterward. The phone number is not the only condition: both paid plans and the free version of Claude are limited to people physically located in a supported location. The list is at https://support.claude.com/en/articles/8461763-where-can-i-access-claude.